**Proof that Anthropic accepted a pod's Kubernetes token**

Confirmation that a self-managed cluster is correctly federated with the Claude API comes from the token exchange, the step in Workload Identity Federation where the pod's projected JWT is traded for an Anthropic credential. Success has two visible marks. One is a string whose first characters are `sk-ant-oat01-`. The other is a lifetime counted in seconds. In the response, the string is found in the `access_token` field and the lifetime in `expires_in`.